**Connecting PHP to Claude on Microsoft Foundry**

*Hi all, my team deployed Claude on Microsoft Foundry and I'm wiring it into PHP. I exported `ANTHROPIC_API_KEY` like I do for the normal client. What else does the Foundry one want?*

A different variable, to begin with: the Foundry client in the Anthropic PHP SDK takes its key from `ANTHROPIC_FOUNDRY_API_KEY`. Its constructor is private, so you create it with `fromEnvironment()`, and you must supply either `baseUrl` or `resource`. Here is the `baseUrl` form:

```php
use Anthropic\Foundry;

$client = Foundry\Client::fromEnvironment(
    baseUrl: 'https://<resource>.services.ai.azure.com/anthropic/v1',
);
```

Substitute your own resource name for `<resource>` in the URL.